Up-front declaration is the preserved-thinking approach on the Claude API for a small, fixed tool set. The complete `tools` array is built before the first request, tools that may not be ready carry `defer_loading: true`, and the array is stored as sent and replayed on every later request. At least one tool should be non-deferred from the start, since deferring all of them can get a 400. Models such as Claude Mythos 5.2 and Claude Haiku 5.5 check thinking blocks against the tools sent, and replaying the stored array keeps them valid. With the tool search tool present, unavailable tools stay out instead.